**Worked example: the steps between setup and launch of Claude for Education**

Priya is the Primary Owner of her university's Claude for Education account. The plan is active, and she has four items to finish before going live.

**1. Choose features.** Administrators of Claude for Education pick the Education features they want and configure them in the account. Priya considers project visibility and sharing, connectors (which extend Claude's capabilities), and web search. She decides on each one and configures her choices.

**2. Learn the administrative tools.** She then gets familiar with the administrative features, using one Help Center article for each:

- "How to access audit logs"
- "Purchase and manage seats on Enterprise plans"
- "Configure custom data retention controls"
- "Manage user feedback settings"
- "How can I disable public projects?"

**3. Read up on data handling.** To understand how the account's data is retained and handled, Priya opens the commercial customers collection of Anthropic's Privacy Center at privacy.claude.com. There she finds FAQs on Anthropic's policies, details of the terms of service, and information about privacy controls.

**4. Document the escalation channel.** Anthropic's recommendation is that a university establish a documented support channel for any user escalations before Claude for Education goes live. Priya writes down how students and faculty should escalate questions within the university and publishes it ahead of launch.

With the features configured, the administrative tools reviewed, the Privacy Center consulted, and the channel documented, she opens the account to users.